For someone running Claude on Microsoft Foundry or Claude Models on Google Cloud (Google managed), the Messages API is the listed way to control which hosts web search and web fetch can reach. It covers all models there, with the status Available. Neither platform lists Managed Agents for this purpose. The controls are the web domain restriction fields `allowed_domains` and `blocked_domains`, set on `web_search` or `web_fetch` in the request.